# The returns-analysis Skill in Claude for Financial Services

Anthropic's GitHub repository anthropics/financial-services contains an agent plugin called valuation-reviewer, and one of that plugin's skills is returns-analysis. Its definition lives at `plugins/agent-plugins/valuation-reviewer/skills/returns-analysis/SKILL.md`.

The skill builds quick sensitivity tables for evaluating private equity deals. The tables report two measures: IRR (internal rate of return) and MOIC (multiple on invested capital). Returns are modeled across scenarios for entry multiple, leverage, exit multiple, growth and hold period.

Three occasions call for it: sizing up a deal, stress-testing assumptions, and preparing returns exhibits for an investment committee (IC). Its description lists the phrases that trigger it: "returns analysis", "IRR sensitivity", "MOIC table", "what's the return at", "model the returns" and "back of the envelope".

Once triggered, the skill takes Claude through a workflow of five steps:

1. Gather the deal inputs.
2. Calculate base case returns.
3. Build sensitivity tables.
4. Run a scenario analysis.
5. Produce the output.

The final step yields two deliverables. The first is an Excel workbook that holds an assumptions tab, the returns calculation, sensitivity tables formatted with conditional coloring, and a scenario summary. The second is a one-page returns summary suitable for an IC deck.

According to the repository's README, nothing in it constitutes investment, legal, tax or accounting advice. Its agents draft analyst work product for review by a qualified professional, and every output is staged for human sign-off.